**Q: What's the minimum code change to go from Claude Fable 5.1 to Claude Fable 5.2?**

Swap the model ID string. Wherever your code passes `claude-fable-5-1`, pass `claude-fable-5-2`. In Python:

```python
model = "claude-fable-5-1"  # Before
model = "claude-fable-5-2"  # After
```

The ID `claude-fable-5-2` is the one used on the Claude API, Claude Platform on AWS, Google Cloud and Microsoft Foundry. Amazon Bedrock differs: it serves Claude Fable 5.2 on the `bedrock-runtime` endpoint only, through an inference profile ID such as `global.anthropic.claude-fable-5-2`. The string swap is the first step of the migration. Follow it with a review of history edits, model switches, computer use, the advisor model and your evals.